**`usage.iterations` on a stream that fell back**

`usage.iterations` arrives in the final `message_delta` of a Claude stream that the SDK's client-side refusal fallback middleware (beta) moved to another model. It is one of three traits of such a stream. The middleware adds the fallback model's events to the stream that is already open, so the caller sees a single `message_start` no matter how many models took part, and a `fallback` block appears at each point where one model handed over to the next.